**Runbook: the Monday sales summary came out wrong**

A Cowork scheduled task runs in the cloud, reads several files, and produces a summary as an artifact. These steps use the Compliance API of a Claude Enterprise organization to see what the run received and produced.

**Find the run.** Cowork cloud runs are remote sessions owned by the task's owner. The remote list endpoint returns owner, organization, status, timestamps, `product_surface`, and `scheduled_task_id`; match that last field to the task, then pick Monday's timestamp. If someone reran the job by hand on a laptop, that is a local session. Its metadata, from the list and retrieve endpoints, gives `user.id`, email address, organization, workspace, `product_surface`, `created_at`, and `updated_at`, with no `status`.

**Inspect the inputs.** Prompts appear as `text` blocks. File names and text contents appear in tool-call inputs and outputs. A chart image will be missing, because remote transcripts omit non-text blocks; the local rerun would instead show a placeholder `text` block like `[image content not shown]` with `truncated` set to `true`. Neither returns raw file bytes.

**Inspect the output.** Assistant responses are text output only, and the summary's generated content is inside tool-call inputs.

**Add telemetry.** If Cowork's OpenTelemetry (OTEL) logging already streams per-event telemetry to your infrastructure, join it to the session on the shared organization and user identifiers. For session content, Anthropic recommends the Compliance API, although OTEL can capture prompts and responses too.

**Does not apply to Claude Code.** A Claude Code cloud scheduled task produces Claude Code cloud sessions, which the session endpoints usually do not return. A run belonging to a project in the new projects experience can be returned (see the `project_ids[]` filter).